A warehouse-scheduling service has run on `claude-opus-4-6` for months. To get a second opinion on tricky shift plans, its developer wrote a side script that sends drafts to a newer model and pastes the reply into the next prompt.

The Claude API's advisor tool (beta `advisor-tool-2026-03-01`) puts that consultation into the request itself. The top-level `model`, called the executor, stays `claude-opus-4-6`, and the tool definition names an advisor model that offers planning guidance mid-generation:

```json
{"type": "advisor_20260301", "name": "advisor", "model": "claude-opus-5-5"}
```

A `claude-opus-4-6` executor accepts `claude-mythos-5-2`, `claude-fable-5-2`, `claude-mythos-5-1`, `claude-fable-5-1`, `claude-mythos-5`, `claude-fable-5`, `claude-opus-5-6`, `claude-sonnet-5-6`, `claude-opus-5-5`, `claude-opus-5`, `claude-opus-4-8`, `claude-opus-4-7`, `claude-opus-4-6`, `claude-sonnet-5-5`, `claude-sonnet-5`, or `claude-haiku-5-5` as advisor. `claude-sonnet-4-6` and `claude-haiku-4-5` are absent from that list, and an invalid pairing returns `400 invalid_request_error`.